A continuous-improvement analyst is preparing a briefing for plant leadership. She suspects that typing data in by hand is common across the industry and wants a figure, with its origin, to back that up. One figure appears in Anthropic's November 12, 2026 announcement of Claude for Manufacturing, its plugin for manufacturers. There Anthropic cited a 2025 survey by the Manufacturing Leadership Council in which 79% of manufacturers said they enter data manually. The number comes from the council's survey and reflects what manufacturers reported about themselves. Anthropic used it to support its point that manufacturing teams can spend much of the day gathering information. The company's argument was that when Claude carries each process to the point of review, an estimator can focus on the price, a quality engineer on the fix, and a technician on what to check first.